Within their first week, new hires at Anthropic can become effective contributors, and the company describes the improvement in their time to productivity as significant. Questions that once meant filing a ticket and waiting days are now resolved in minutes. Anthropic credits both results to the internal assistant it built for company knowledge, called Ask Claude.